**Finding where, when and how a Claude Code session is running**

To learn which directory a Claude Code session works in, read `cwd` from its entry in `claude agents --json`. For its start time, read `startedAt`, measured in Unix milliseconds rather than seconds. To tell interactive from background sessions, read `kind`. Every entry has those three.

The short ID for attaching, reading logs or stopping is in `id`, and progress (`working`, `blocked`, `done`, `failed`, `stopped`) is in `state`. Those two come with background sessions, which agent view (research preview) manages.

```bash
claude attach <id>
claude logs <id>
claude stop <id>
```